**Planning a move off `computer_20251124`**

An integration built on a beta computer use version such as `computer_20251124` was not forced to change on August 19, 2026, since earlier beta versions remained available on the Claude API. Upgrading brings a different request shape and different tool handling, so it takes code changes. In return, the newer form dropped the beta header, enabled `zoom` by default, allowed per-member settings in `configs`, and supported batches of several actions per turn. That form is `computer_toolset_20260801`.